The Cafeteria connector for Claude keeps its data tools read-only, so ranking mentions, analyzing named brands and running ClickHouse SQL on Cafeteria's young-consumer research all read data without writing it. The connector has exactly one write action. That action notifies the Cafeteria team about a custom table, meaning a custom research table for a question the data doesn't cover, which the user asked for.